A coding instructor prepares classroom laptops with Claude Desktop on third-party (3P), configured only through the local configuration file. For an offline exercise, she wants Claude's shell commands in Code sessions to reach nothing on the internet.

Leaving the egress allowlist out of the file doesn't turn on Claude Code's sandbox by itself. To turn it on with no host allowed, she sets `allowedEgressHosts` to `[]` in the file. On laptops with a version before Claude Desktop 19.28495.0, she sets `coworkEgressAllowedHosts` instead, because those versions ignore the newer name.

Two limits remain. The device's user can edit the local file, so a student could change the setting; to prevent that, the configuration must come from a managed source such as an MDM profile. The empty list also doesn't limit shell commands where the sandbox doesn't run, such as on Windows.